Claude Code was adopted extensively by the engineering team at Wordsmith, a company that builds AI-powered technology for in-house legal teams. The team dropped many licenses in favor of Claude's development environment. According to Anthropic's case study on Wordsmith, the shift delivered a 20-30% improvement in developer velocity and accelerated feature development across the company's platform.